"Remote Control requires a full-scope login token" means that Claude Code is authenticated with a long-lived token from `claude setup-token` or the `CLAUDE_CODE_OAUTH_TOKEN` environment variable. Such tokens can't establish Remote Control sessions, which connect claude.ai/code or the Claude app to a session on your machine. Resolve it in three steps: remove `CLAUDE_CODE_OAUTH_TOKEN` from your shell environment or from the `env` block of your settings file, run the command below, and restart Claude Code.

```bash
claude auth login
```